Through the Claude Tag API, which is in beta and open only to Claude Enterprise organizations, a Bundle (a named set of access for Claude in Slack) can be attached to or detached from a channel or workspace. The API can also change parts of the Bundle, including these:

- Instructions for Claude
- GitHub repositories
- Plugins that the Bundle loads
- Credentials for outside services
- Allowed and blocked domains